**What does the threats section look like in the threat model from the Cookbook's vulnerability detection agent?**

It is a table. In the Claude Cookbook recipe "The vulnerability detection agent" (published April 22, 2026, built on the Claude Agent SDK in Python with `claude-opus-4-7`), the schema that the bootstrap prompt hands the agent defines section 4 this way:

```
## 4. Threats
| id | threat | surface | asset | impact | likelihood |
```

The bootstrap turn is the first pass, made from source code before any application owner has been consulted. In the published sample run against `canary.c`, a small C file with planted bugs, the agent filled the table with seven rows, T1 through T7. Code-level bugs carried file and line ranges, such as canary.c:8-9 for the heap overflow.